**Q: While debugging I want to run a quick line of MicroPython on my Cardputer-Adv, say to see which files are on it. Does the Cardputer Buddy tooling have something for that?**

It does: `repl_run.py`, in the `buddy/scripts/` directory of the `build-with-claude` clone, executes a one-shot REPL command on the device. The code to run is passed through the `--script` option. The example in the cardputer-buddy skill, part of Anthropic's cwc-makers plugin, matches your case, since it prints the contents of `/flash`:

```bash
python3 buddy/scripts/repl_run.py --port <PORT> --script "import os; print(os.listdir('/flash'))"
```

`/flash/` is where the m5-onboard skill installs the MicroPython app bundle. Set `<PORT>` to the value that `detect.py` reported last run, such as `/dev/cu.usbmodem1101`.